**Delete User Profile with curl (Claude API)**

The Claude API's Delete User Profile endpoint is called with curl against `api.anthropic.com` as follows:

```bash
curl https://api.anthropic.com/v1/user_profiles/$USER_PROFILE_ID \
    -X DELETE \
    -H 'anthropic-version: 2026-10-21' \
    -H "Authorization: Bearer $ANTHROPIC_API_KEY"
```

`$USER_PROFILE_ID` holds the `uprof_` ID of the profile to remove, and `-X DELETE` sets the HTTP method. The API key in `$ANTHROPIC_API_KEY` is sent as a bearer token in the `Authorization` header. The application should stop sending the profile's ID before this command runs.